**GitHub Enterprise Server support in cloud sessions**

GitHub Enterprise Server instances that an organization hosts itself are supported by Claude Code cloud sessions, the Claude Code sessions that run on cloud infrastructure. The support covers Team and Enterprise plans. It matters because pull request creation, and repository cloning in Anthropic-hosted environments, require GitHub. Enterprise users also need a seat that includes Claude Code in order to use cloud sessions at all.